**Channels Claude can search**, the Claude Tag setting that decides which public Slack channels workspace search covers, is set per scope. It appears in the **Channels** group on the **Advanced** tab of the **Slack** page, of a workspace's page, or of a channel's page. All of these pages are under **Claude's access > Channels**. Changing the setting needs an Owner of the Claude organization.